An IT administrator runs Claude Code for a 300-person engineering organization and has to decide whether an internal testing plugin is worth keeping. His current method is a survey that few people answer.

Because he administers Claude Code for the organization, he has two better sources: OpenTelemetry events and the Analytics API. They count plugin installs and skill activations across every machine. Installs tell him how widely the plugin has spread, and skill activations tell him whether its skills are being run. Claude Code exports the OpenTelemetry events to the organization's own setup.

This view comes from his administrative role. Claude Code records plugin usage on each installer's machine and doesn't send it back to the plugin's author, so the engineer who wrote the plugin doesn't get these counts just by being its author.